**`Notification`, `PreCompact` and `PostModelSwitch` timeouts (Claude Agent SDK)**

`Notification`, `PreCompact` and `PostModelSwitch` hook callbacks in the Claude Agent SDK are handled leniently when they exceed their timeout: Claude Code logs the failure and continues. For `PreCompact`, that means a timed-out callback does not hold back compaction by default. Setting `onFailure: "block"` changes this, so that compaction is blocked when the `PreCompact` callback times out.